Before ordering ingredients, a bakery chain's purchasing agent on the Claude API pages through several supplier catalogues to learn who has the lowest flour price. Those catalogues then ride along in the conversation for the rest of the order.

A subagent fits this step. It is a nested loop that absorbs its own heavy tool results and returns one line to the parent, here the supplier and the price. It can optionally run on a cheaper model. The lookup qualifies because it is both bulky and self-contained.

Two limits apply. If the deciding model needs the intermediate context to judge well, for instance to weigh delivery terms spread across the catalogues, the subagent should be skipped. And a subagent begins with a fresh prefix and shares no prompt cache with the parent, which belongs in the cost comparison.